**Q: My team signs off on every model before anyone uses it in Claude Code. A colleague says there's a setting that keeps new releases locked until we add them ourselves. Is she right?**

She is. In Claude Code's managed settings, set `availableModelsMatch` to `exact`. With that value, each entry in `availableModels`, your list of available models, allows only the version it names. A newly released model therefore stays blocked until an admin lists it. Anthropic suggests this configuration for the situation you describe, where a team approves each model before it is used. Once your team has approved a new release, an admin adds that version to `availableModels`.